**Is there any Claude model that tolerates `block_binding` settings on a request where thinking is disabled? I'd like one shared config object.**

None does. If a Claude API request has thinking off and also includes `thinking.block_binding.prefix_mismatch_behavior`, the result is a 400 error on every model. Two thinking modes count as off here: `"disabled"` and `"between_tools"`.

The setting, part of the `thinking-binding-controls-2026-08-01` beta, chooses how the API treats thinking blocks that fail the prefix check, which detects changes to the `system`, `tools`, or messages before a block. Build your config so the field appears only when thinking is on. In Python, an accepted shape looks like this:

```python
thinking={
    "type": "adaptive",
    "block_binding": {"prefix_mismatch_behavior": "drop_block"},
}
```